The `id` field of a Compliance API Activity Feed activity is the key for deduplication in SIEM (security information and event management) rules for Security posture. Before a rule counts activities, deduplicate them by `id`. Anthropic's sample rule for bursts of attestation changes by one person does this in its threshold clause, which counts distinct values:

```sql
| where count(distinct id) >= 10
```

The 10 is an example threshold.